**Questions from a Humanities Master's Student about Claude Campus Ambassadors**

*Is there a place for a humanities student in Anthropic's campus program?*
Yes. Claude Campus Conversations, the grad track of Claude Campus Ambassadors, is for master's students in either STEM or the humanities who are passionate about ensuring that AI has a positive impact on education and society. The program is closed for Fall 2026.

*What does a leader of Claude Campus Conversations do?*
The leader hosts discussion groups and events where fellow students take up the big questions in AI and society. To help peers build AI fluency, the leader also creates spaces for students to showcase and discuss what they have built with Claude. The track includes visiting the Anthropic office and connecting with the global ambassador community.

*How much AI experience is needed?*
Applicants do not need to be experts in all areas, though Anthropic does expect some AI fluency and some proficiency with Claude. The expectation of actively using Claude in research belongs to the separate PhD Track, where Anthropic looks for scientists.

*What have ambassadors said about the role?*
Charles Zuo of NYU said that being a Claude Campus Ambassador opened conversations about AI with students, researchers, professors and staff. Zuo described helping people explore how Claude can support their work while raising awareness of safe, responsible AI. Zain Mirza of LSE called being a Claude Ambassador one of the most rewarding parts of university, citing packed-out AI events, direct feedback to the team and a network that grew threefold.